**Confirming that a Helm tunnel stack is really down**

The goal, once a compromised Claude Enterprise MCP tunnel is archived, is a pod list with no tunnel pods. A failed setup Job's `mcp-tunnel-setup` pods are tolerated until you delete the stored credentials, and Argo CD installs may keep finished `mcp-tunnel-cert-renew` CronJob pods. Any other tunnel pod means running the stop commands again. On Helm, those commands, which cut open calls, are:

```bash
kubectl delete deployment,replicaset -n mcp-tunnel -l app.kubernetes.io/instance=mcp-tunnel --cascade=orphan
kubectl delete pod -n mcp-tunnel --grace-period=1 \
  -l app.kubernetes.io/instance=mcp-tunnel,app.kubernetes.io/component=gateway
helm uninstall mcp-tunnel -n mcp-tunnel
```

The list to inspect comes from `kubectl -n mcp-tunnel get pods`.